`GetWebhook` is the AWS IAM action on Claude Platform on AWS, written `aws-external-anthropic:GetWebhook`, that authorizes `GET /v1/webhooks/{id}`. What comes back from that route is webhook metadata only. The signing secret is left out of the response because webhook signing secrets are write-only, so granting `GetWebhook` to a principal does not let it retrieve a webhook's secret through this route.